Fabrication risk is highest, according to Anthropic's aia-generation skill, when a model-knowledge citation names an exact location in a law. Sub-paragraph letters, NYC LL 144 rule sections, Colorado AI Act subsections, annex references and EU AI Act article numbers all fall in that group, and each one should always be checked against a primary source. In AI impact assessments from the claude-for-legal ai-governance-legal plugin, Claude labels such citations `[verify-pinpoint]`.